Claude Science is not a validated system, which matters for GxP-regulated workflows. Anthropic says organizations typically deploy it in research, analysis, and draft-support roles, with a qualified scientist or reviewer approving every output before it enters a validated record, a regulatory submission, or a publication. Every artifact carries four-layer provenance (description, code, conversation, and environment snapshot), which gives the reviewer a complete record of how each result was produced. Anthropic advises pairing the deployment with the organization's own CSV/CSA (computer system validation/computer software assurance) assessment of the surrounding process.